**Our in-house HTTP wrapper calls Claude: can its requests still join our traces?**

*Years ago we wrote our own TypeScript HTTP wrapper, and every Claude API request goes through it instead of `@anthropic-ai/sdk`. I've been told that means Claude's API spans can never attach to our OpenTelemetry traces. True?*

No. Raw HTTP and third-party clients can make the link themselves. While one of your spans is active, copy its trace context (the data that identifies the current trace and span) into the headers of the outgoing request:

```typescript
new W3CTraceContextPropagator().inject(context.active(), headers, defaultTextMapSetter);
```

`headers` stands for the request headers that your wrapper is about to send, and `context.active()` supplies the context of the active span. The line depends on two packages, `@opentelemetry/core` and `@opentelemetry/api`.